**Choosing a filter for Managed Agents spans**

Decide how much of a Claude Managed Agents session you want to see before filtering its OpenTelemetry spans. For a chronological account of a single thread, collect the spans that share a session thread ID and order them by start time. That ID lives in `gen_ai.conversation.id`. For everything the session did, on every thread and in every trace it touched, the attribute to group by is `anthropic.session.id`. The distinction matters most with multiagent orchestration on, when one session can have several threads.